**Claude Code requests keep timing out behind our proxy. Which setting do I raise, and is it a cap on the whole streamed reply?**

Raise `API_TIMEOUT_MS`. It sets how many milliseconds each API request attempt gets to receive its response headers. Once the headers arrive, it places no limit on how long a streaming response runs, so it isn't a cap on the whole stream.

The default is 600000 (10 minutes), and the largest accepted value is 2147483647. Slow networks and proxy routing are the usual reasons to increase it. This example for macOS, Linux or WSL allows 20 minutes:

```bash
export API_TIMEOUT_MS="1200000"
claude
```

Non-streaming requests are treated differently: when you set a positive value, each attempt must finish within it.